An email-drafting plugin uses a third-party monitoring library that already records one client's Claude calls. After upgrading the Anthropic SDK, the developer sees each of those requests twice in her traces.

The Anthropic SDK's own OpenTelemetry spans, its trace records of requests and tool uses, are on by default. They can be turned off for one client, which suits a case where another library already traces the SDK. In Python:

```python
from anthropic import Anthropic

quiet_client = Anthropic(open_telemetry=False)
```

The environment variable `ANTHROPIC_OPEN_TELEMETRY=false` also turns spans off, unless the client is passed `open_telemetry`, which overrides it. In TypeScript, Java and PHP the option is `openTelemetry`, and in C# it is `OpenTelemetry`. Go has `option.WithoutOpenTelemetry()`, and Rust has `.open_telemetry(false)`.